The raw Zoom Video SDK is the option that the Zoom plugin's `ui-toolkit/web` skill recommends in place of the prebuilt Zoom Video SDK UI Toolkit under certain conditions. The skill lists four: the developer needs complete custom UI control, is building a non-standard video experience, needs access to raw video/audio data, or wants to build their own rendering pipeline. The skill belongs to the partner-built Zoom plugin for Claude.